**Q: Zoom Meeting SDK, Windows: what numbers do I pass for languages in live transcription?**

Both `SetMeetingSpokenLanguage()` and `SetTranslationLanguage()` on `IClosedCaptionController` take an integer language ID. The Windows Meeting SDK captions guide in the Zoom plugin lists these common IDs:

| ID | Language |
|----|---|
| 0 | English |
| 1 | Chinese (Simplified) |
| 2 | Japanese |
| 3 | German |
| 4 | French |
| 5 | Russian |
| 6 | Portuguese |
| 7 | Spanish |
| 8 | Korean |

For a meeting spoken in English and translated into Spanish, you would pass 0 as the spoken language and 7 as the translation language. In this snippet `g_captionController` points to the meeting's `IClosedCaptionController`:

```cpp
err = g_captionController->SetMeetingSpokenLanguage(0);
err = g_captionController->SetTranslationLanguage(7);
```